**Decision guide: does Midpage Legal Research fit the task?**

Midpage Legal Research is a Claude marketplace plugin for legal research and litigation work. These questions help match it to a job.

**Is the question about US law?** The plugin connects Claude to US case law, statutes, regulations and agency guidance, at both the federal and the state level.

**Do you have a Midpage account?** One is required.

**Do you need current court records as well as published law?** Alongside opinions, statutes and regulations, the plugin offers live dockets from federal and state courts. Users can review dockets and filings from PACER and from state courts.

**What do you have to start from?** A citation, a few keywords or a description of the legal issue will each do, since Claude can search court opinions by any of the three.

**Do you need quotations you can trace?** The supporting quotations that Claude retrieves while analyzing case law and examining its reasoning arrive with links to the original documents.

**Will the research feed a written document?** Briefs, motions and legal memoranda grounded in primary law are the drafts that the marketplace listing names, together with developing arguments.

**Which tools come with it?** There are six: `searchLaws`, `analyzeLaw`, `search`, `getCaseDocument`, `analyzeCaseDocument` and `analyzeCaseDocket`.